A Zoom Contact Center iOS app that cannot rejoin or resume has two likely trouble spots. The problem may lie in its lifecycle callbacks, or its deep-link/scheme configuration may be mismatched. This pairing of symptom and causes is the third entry in the "Fast Decision Tree" of the Contact Center iOS 5-Minute Preflight Runbook, found in the partner-built Zoom plugin in anthropics/knowledge-work-plugins.